SEP-991, the Model Context Protocol proposal created on 2025-07-07, covers phishing among the security implications of OAuth Client ID Metadata Documents, where a client's ID is the HTTPS URL of its metadata. Its phishing prevention measure is to display the client's hostname prominently. Among its best practices, SEP-991 also recommends considering additional warnings when the domain is new, unknown or localhost. The proposal is Final and preserved as a historical record, so the current MCP specification is the authority on present requirements.